**Q: We're a Commercial org and our engineers plug pay-as-you-go keys into Claude Code. What has to be in place for that traffic to get zero retention?**

Your organization needs a Legacy ZDR (legacy zero data retention) arrangement for the Claude API. When the Commercial organization that owns the pay-as-you-go API keys has that arrangement, Claude Code use with those keys is covered. Without it, using API keys gives you no ZDR coverage. Your contract terms or your Anthropic account representative can confirm whether the arrangement exists.

Check the Claude Code metrics logging setting too. If it is enabled, productivity data such as usage statistics is exempt from ZDR and may be retained, even though the organization holds the arrangement.